An organizational consultant is studying how investment firms close the gap between people who understand clients and people who build software. He wants a recent example of how one such firm arranged its teams.

As of November 9, 2026, JPMorganChase's Asset & Wealth Management business offered one, according to Anthropic's article of that date. The business was putting the people with the deepest business insight and the boldest ideas alongside its technology and product experts, grouping them into small, empowered teams. Anthropic said this arrangement was helping them more easily build and deliver customized client investment solutions at scale. The same article noted that Claude Code had become part of that business's engineering workflow.